# Design note: how MCP references name prompts and resources

A `completion/complete` request in the Model Context Protocol (MCP) asks a server for completion options, and its `ref` parameter says what is being completed. The 2026-07-28 schema accepts two reference types there, and each announces itself through a fixed `type` string.

```typescript
interface PromptReference {
  name: string;
  title?: string;
  type: "ref/prompt";
}

interface ResourceTemplateReference {
  type: "ref/resource";
  uri: string;
}
```

`PromptReference` identifies a prompt. Its `type` is always `"ref/prompt"`, its `name` is required, and its `title` is optional. `ResourceTemplateReference` points to a resource or to a resource template definition. Its `type` is always `"ref/resource"`, and its required `uri` holds either the URI or the URI template of the resource. A prompt is therefore addressed by name and a resource by URI.

The prompt reference has two text fields because they serve different readers. The `name` is intended for programmatic or logical use. The `title` is intended for UI and end-user contexts, and it is written to be understood even by people who do not know the domain's terminology. `PromptReference` inherits both fields from `BaseMetadata`.

Since `title` can be missing, a client needs a fallback, and the rule is to display `name` in that case. A reference such as `{"type": "ref/prompt", "name": "code_review"}` would be shown as `code_review`. One exception applies to the `Tool` type: when a tool has no `title`, its `annotations.title` should be given precedence over `name`, if that annotation is present.